A chief financial officer has ten minutes before a meeting about a possible acquisition. He wants the part of the profile that pulls everything together, and he needs to know whether it is reported data or judgment. In a Corp Dev (Corporate Development) tear sheet made with the S&P Global plugin's tear-sheet skill, that part is section 8, Integration Considerations.

The template calls it the "analytical capstone" of the document and marks it as required: it must not be cut. It consists of 3-4 substantive bullets synthesized from everything earlier in the profile. The template also settles his second question. These bullets must be clearly labeled as analytical observations, not as facts from the data source, so the CFO can tell the inferences apart from the S&P Global figures in the tables.